A freelance developer named Hana is making a client-facing order tracker on top of a bakery's Teable data. She has been using the chat inside Teable to shape the app, but she would prefer to work from her own laptop.

The Teable plugin for Claude includes `teable-app-builder` for this situation. It is for building, changing, running and publishing a Teable app from the user's machine with the `teable` CLI, Teable's command-line tool, instead of the in-app chat. A Teable app here means an App Builder app, which is Next.js on Teable data. With `teable-app-builder`, Hana can create the tracker, revise it, run it and publish it from her laptop.

One detail from the plugin's listing still applies: App Builder and the AI steps in apps run on AI models that Teable operates, so Teable's models, not Claude, write those results.